An `anthropic_beta_vault_credential` in the Anthropic Terraform provider (beta) is tied to an agent's MCP server through one argument, `mcp_server_url`. The API makes the match by URL alone. The value therefore has to be the same URL that appears in the agent's `mcp_servers` entry for that server, since nothing else about the credential is used for matching.